**Someone seems to be using Claude to infringe my copyright. Can I do anything about it, or is Anthropic hands-off?**

You can report it. If you believe a person using Claude is infringing your copyright, send Anthropic a notice of the alleged infringement. Anthropic will then take appropriate action under the U.S. Digital Millennium Copyright Act (DMCA) or under applicable local copyright laws, and also under the EU Digital Services Act. So the process draws on more than U.S. law. Notices go in through an online form linked from the Anthropic Privacy Center article on reporting copyright infringement, or by mail to Anthropic's Legal / Copyright Agent.